`/commit` is a slash command in Anthropic's Commit Commands Plugin for Claude Code. It creates a git commit with an automatically generated message and works in six steps. It analyzes the current git status, reviews both staged and unstaged changes, examines recent commit messages to match the repository's style, drafts a message, stages the relevant files and creates the commit. It is run by typing:

```bash
/commit
```